**Instance role or separate key for the agent file bucket on Compose?**

*Our cloud best practice is "no static keys, attach a role to the machine." I'm setting up a bucket for the Files API on self-hosted Claude Managed Agents under Docker Compose and planned to follow that.*

That practice doesn't fit this setup. When the server runs on Docker Compose and its file store (the place that holds each file's contents) is a bucket, give the bucket its own credential and pass that credential to the server. Code that runs inside an agent session could take the host's cloud role, and a role with access to the bucket would let that code reach every file. The Files API is in preview on self-hosted servers and stays off until you provide a store.